**Q: One of my clients holds power of attorney on someone else's account, and the custodian name search will find it. I expect Claude for Financial Advisors asks me about it in its reply before counting it. True?**

True. The plugin's rules for account-only systems, which record accounts and owners but no households, cover a search that turns up an unconfirmed account with a tie to the household. A household member holding a power of attorney is their example. Claude is told to mention that account in its reply to you, give the person's role, and ask whether the account belongs in this review. If you say it does, it joins the confirmed set of accounts. Until then it is outside that set, so it stays out of the household's figures and documents.